An Inference hooks verdict is the small JSON object that a Claude Enterprise organization's AI security server returns for a governed request. It has two possible outcomes, allow or deny. Allow lets inference proceed, while deny rejects the request and carries a user-facing reason in `deny_reason`. Rewriting or redacting a prompt is not supported, so the server can't hand back a modified version. An allow verdict looks like this:

```json
{"action": "allow"}
```